**The Android native bridge in the Zoom plugin's virtual-agent skill**

The Zoom plugin, kept at `partner-built/zoom-plugin` in Anthropic's `knowledge-work-plugins` GitHub repository, is a Claude plugin for planning, building and debugging Zoom integrations. Its virtual-agent skill carries an Android example file, `js-bridge-patterns.md`, which presents three patterns: injecting a native bridge, relaying support handoffs, and governing URLs.

A native bridge here means a JavaScript object, placed on the page inside an Android web view, whose functions call out to Android-named objects such as `AndroidExit`. The Kotlin function `injectJavaScriptFunction()` sets it up by composing a string that begins with `javascript:` and handing it to `webView.loadUrl(js)`:

```kotlin
private fun injectJavaScriptFunction() {
    val js = """
        javascript: window.addEventListener('zoomCampaignSdk:ready', () => {
            if (window.zoomCampaignSdk) {
                window.zoomCampaignSdk.native = {
                    exitHandler: { handle: function() { AndroidExit.handleExit(); } },
                    commonHandler: { handle: function(e) { AndroidCommon.handleCommon(JSON.stringify(e)); } }
                };
            }
        });
    """.trimIndent()
    webView.loadUrl(js)
}
```

Two conditions gate the assignment. The script first waits until the window fires `zoomCampaignSdk:ready`, and then it checks that `window.zoomCampaignSdk` exists before writing the `native` property. The object it writes has two members, and each exposes a `handle` function. The `exitHandler` takes no argument and calls `AndroidExit.handleExit()`. The `commonHandler` receives an event `e`, serializes it with `JSON.stringify`, and passes the resulting JSON string to `AndroidCommon.handleCommon`.

Links are treated apart from the bridge, under URL governance. The file assigns the choice between opening a link in-app and sending it to the system browser to `shouldOverrideUrlLoading`, and it directs links marked `target="_blank"` to multi-window callbacks.